Daily triage, meeting preparation, account prioritization, and outreach based on a real, recent signal are four tasks that one connector in the Claude marketplace is said to support. The teams doing this work are in Sales, Marketing, and RevOps. That account of its users and uses comes from the listing for Revealed, which offers sales intelligence to commercial teams selling into healthcare and life sciences.